One support ticket at a slide-template store keeps reopening. A customer at a large company tries the Claude login repeatedly and never gets through, while other buyers have no trouble. The developer has searched the store's code for a bug and found none.

With signing in with Claude, a Beta Service that can change, some people can't approve any sign-in request. One example is a person who belongs only to Claude Enterprise organizations when one of those organizations has verified their email domain. That description may fit this customer.

A person who can't approve a request comes back with `access_denied` on the redirect, the same error that appears when someone declines. The store should say that the sign-in didn't complete, avoid claiming that the customer refused, and offer another way to log in.